**What was Zencoder planning to build next when Anthropic profiled it?**

At the time of Anthropic's case study, the roadmap at Zencoder, a provider of AI agents for software engineering, focused on expanding autonomous capabilities and enterprise features. The team was working on enhanced CI/CD (continuous integration and delivery) integration for 24/7 autonomous development, remote agents with security-first deployment, and multi-agent pipelines for handling complex workflows. It also planned to keep building on its testing strengths to push quality assurance further. The case study presented these as plans and work in progress.